Report-pack, in Anthropic's Small Business plugin, produces two pieces: the pack, which is the owner's custom report from `report-builder`, and the pulse, a context snapshot from `business-pulse`. The skill tells Claude not to deliver these as two messages. They go to the owner together as a single briefing, a rule the skill sums up as "One briefing, one read."